The failed status in Claude Code's `/mcp` view marks an MCP server that couldn't start. Relative file paths in the server's `command` or `args` are a frequent cause. Claude Code resolves those paths against the directory you launched it from, not against the location of `.mcp.json`, so a path that looks right next to that file can point somewhere else.